Running out of context is a risk when one author checks a whole file of MCP server evaluation questions by solving them with the server's tools. The recommended remedy is to parallelize: solve the tasks side by side, collect every resulting answer, and leave edits to the evaluation file until the end. This reminder closes the verification process in the MCP Server Evaluation Guide, which belongs to the mcp-builder skill in Anthropic's anthropics/skills repository.